Talent Perspective is the part of a `strategic-brief` output that comes via the `recruiter` subagent in the chief of staff agent, a Claude Agent SDK example in Anthropic's claude-cookbooks repository. The slash command asks it to cover required team capabilities, hiring implications, retention considerations and the competitive talent landscape.

```markdown
## Talent Perspective (via recruiter)
- Team capabilities required
- Hiring implications
- Retention considerations
- Competitive talent landscape
```